**Q: If I hard-code today's Claude Platform OAuth endpoints and parameters, will they still work the same way later? I assumed a published API is frozen.**

That assumption doesn't hold here. Claude Platform OAuth, the service behind Signing in with Claude and Linked billing, is a Beta Service, meaning prerelease software. While the beta lasts, its endpoints, its parameters, and its behavior can all change, and Anthropic warns that it might not be suitable for production use. Write the integration expecting to revisit it. On the legal side, the service is provided under your agreement with Anthropic, such as the Commercial Terms of Service (https://www.anthropic.com/legal/commercial-terms), and under the Service Specific Terms (https://www.anthropic.com/legal/service-specific-terms).